**Tickets sit unrouted for ages even though Claude classifies them correctly. My job fetches new ones on a relaxed schedule. Related?**

It may well be. What you describe is a pull-based integration: your code pulls the latest tickets from the support ticket system on a given schedule and routes them at pull time. A ticket that arrives just after one pull waits until the next, so a pull frequency that is too low might make routing overly slow. Shortening the interval addresses that, with a limit on the other side, because too high a frequency might make unnecessary calls to the ticket system. The alternative is a push-based integration, where a webhook event from the ticket system triggers your Claude routing service through a public endpoint.